An on-call engineer is woken by an alert, known as a page, for a shopping cart that is throwing errors, yet nobody has released any cart code. Where should she look first?

The sample service map in Anthropic's "Ship Your First Managed Agent" workshop (`memory-seed/service-map.md` in the anthropics/cwc-workshops repository) covers this case for its fictional e-commerce stack. There, checkout and cart share one database, db-primary, and when either service hammers it, the other suffers. The map says that a page on cart with no cart deploy "is very often checkout's problem, and the other way round."

Its advice is to check `db-primary` metrics before blaming the paged service. The wording is "very often", so the neighbouring service is a likely cause that still needs confirming. In that stack the reasoning does not extend to inventory, whose database, db-inventory, is read by nothing else.